# Worked example: opening an investigation at a public university

Suppose counsel at a public university uses the employment-legal plugin from Anthropic's claude-for-legal repository and types "start an investigation into" a set of questionable expense reports. That phrase, like "open an investigation" or `/employment-legal:investigation-open`, triggers Mode 1 of the plugin's internal-investigation skill, which opens a new matter with one block of intake questions.

| Intake question | Counsel's answer |
|---|---|
| Allegation in plain terms | Inflated expense reports |
| Complainant or trigger | An audit |
| Respondent or subject | A department administrator |
| Approximate timeframe | The last two semesters |
| Attorney-directed? | Yes |
| Investigation type | Financial misconduct |
| Union or collective bargaining coverage? | One expected witness is covered |
| Public employer? | Yes |

The type decides which sources checklist is suggested. Expense fraud belongs to financial misconduct, alongside procurement irregularities and embezzlement. The alternatives were HR (harassment, discrimination, retaliation), executive misconduct (COI, undisclosed relationships, governance failures), whistleblower (retaliation for protected activity) and other.

Both representation and employer questions raise flags here. The covered witness prompts Weingarten research, because representational rights at investigatory interviews may apply and alter the interview protocol; a represented complainant or respondent would have done the same. The university's status prompts Garrity research, which applies to government entities, public universities, state or municipal agencies and employers acting under color of state law, since compelled statements in public-sector investigations have special use-immunity consequences that affect how interviews are run and documented.

Claude is therefore instructed to research the NLRA and state public-sector labor statutes, plus the 5th Amendment, the Garrity line of cases and any state analogs, citing primary sources and verifying currency. No interviews take place until the protocol is adjusted.